A working agentic development environment on Amazon Bedrock, tuned to the attendee's own team, is the outcome promised to people who attend one 45-minute Code with Claude session. Attendees get there by setting up Claude Code in Bedrock, giving it their team's conventions through CLAUDE.md, and converting routine workflows into reusable agent skills. That promised result comes from the description of the Code with Claude session on Claude on AWS.